A returning customer who earlier asked an in-app assistant to remember something will see it applied in the new session. The same assistant can fit a set of items for a room, event, or trip to a budget, or narrow a stated need down to finalists and recommend one. It shows the cart, order status, plans, comparisons, and products as UI components inside the conversation. These abilities describe the shopping agent in Claude for commerce, an open-source blueprint for commerce agents on Claude.